**Q: If I put "500" in a Claude Managed Agents session budget, that caps the session at five hundred dollars, yes?**

No. The budget amount is in cents, so "500" is $5. The notebook `CMA_cap_session_spend.ipynb` in the anthropics/claude-cookbooks repository teaches this enforced spend ceiling on one session, which is set through the `budget` field on `sessions.create`.

To track spending, the notebook covers the `session.usage` snapshot events and `usage.list_cost`. It also covers the `budget_reached` pause. The cap isn't fixed at creation: the notebook shows raising, lowering and removing it with `sessions.update`.